Connecting a tool with no native connector follows a set sequence in the Branch C sample transcript for `smb-onboard`, the onboarding skill of Anthropic's Small Business plugin. The connector directory is checked, the absence of a native ServiceTrade connector is confirmed, and the tool is located on Zapier, where it has work-order actions. A link goes to the owner, who does the clicking and signs in on Zapier's own page. The skill that carries out the lookup and sends the link is `build-connector`.